**A chat interface that shows Claude's thinking during slow tool calls**

When an application displays Claude's responses or thinking to its users, they may see a short tag that the application never created and that doesn't match any tool call `id`. Since readers can see it, its presence can't establish that a tool result is genuine. No code has to send or parse it, because Claude alone makes use of it. The tag is the reference that the Claude API gives each async tool call in the text it adds to results.